A trail-race results aggregator runs on claude-fable-5-1, and a sister project at the same company uses claude-mythos-5. Both now need to page through timing companies' result tables, which only appear after clicking into each race. The shared-library maintainer wants one allowlist covering these two model families.

Claude Platform's browser use tool, which lets Claude navigate, read, and interact with webpages in a browser the application runs, supports six Fable and Mythos models. As a Python allowlist:

```python
BROWSER_USE_MODELS = {
    "claude-fable-5-2",
    "claude-fable-5-1",
    "claude-fable-5",
    "claude-mythos-5-2",
    "claude-mythos-5-1",
    "claude-mythos-5",
}
```

Both projects' models are in the set, so neither has to switch. Each adds `{"type": "browser_toolset_20260801"}` to the `tools` array of its Messages API request. Several Opus and Sonnet models and claude-haiku-5-5 are supported as well, so this set covers only the two families in question.